# The life of a Bundle credential in Claude Tag

This timeline follows one credential through the beta Claude Tag API. A Bundle is the object that holds the credential, and sessions that use the Bundle benefit from it.

**Creation.** `POST /v1/organizations/claude_tag/bundles/{bundle_id}/credentials` adds the credential. Claude Tag does not test the secret against the service, and no response sends it back.

**Use.** From then on, sessions using the Bundle can reach the credential's hosts and paths with any HTTP method, and Claude Tag attaches the credential to those requests. In an Anthropic-hosted environment, Claude's fetch tool is excluded, as are API requests and Git operations on GitHub.

**Inspection.** A `GET` on the creation path lists the Bundle's credentials, newest first by `created_at`. A `GET` on `.../credentials/{credential_id}` returns one. Neither reveals a secret.

**Change.** `POST /v1/organizations/claude_tag/bundles/{bundle_id}/credentials/{credential_id}` edits the credential under the same identifier. Omitted fields stay as they were, and one refused field means that nothing is stored. The secret has to be included in two cases: when the credential would match requests that it did not match before, and when a setting in `auth` changes. If `read_only` is true, the credential is changed in claude.ai.

**Deletion.** `DELETE` on that same path removes the credential together with the access to hosts that it gave. Claude Tag stops sending it within about a minute. There is no undo, and the secret is not revoked at the service.